Dynamic content located above a cache breakpoint breaks prompt caching on the Claude API, because a hit requires the prefix to match. Avoiding mistakes of that kind takes planning before any breakpoint is set. Sort the request's inputs by how stable they are, keep the prefix-match invariant intact, choose an established breakpoint pattern, and check the result against known anti-patterns. Only then add the `cache_control` markers that define the breakpoints, since guessing at their positions is the practice to avoid.